**Can Claude tell me what my team typed into our tracker?**

*Question:* We have a tracker that Claude built for us, and people have been adding things all week. Can I just ask Claude what's in there, or do I have to read it all myself?

*Answer:* You can ask. Your tracker is a custom artifact, an interactive page Claude builds from scratch for a request. Once it saves entries, a feature that needs a paid plan, Claude can answer questions about them in the conversation. Before a meeting, try "Summarize what the team added this week." Claude can also change the saved entries when you ask. At the start of a month, for instance, you could write "Clear last month's entries" and let Claude do it.